256 characters is the maximum length for either address entered when connecting an authorization server to Claude Tag through **Federated agent access**. An admin who exceeds it on the issuer should look for extra pasted text, since only the issuer identifier belongs there, something like `https://auth.example.com`. The limit is the same for the **Token endpoint** field and the **Issuer URL** field, both in the **Connect an authorization server** dialog.